**Q: We review leases all day. If we use the Kolena connector for Claude, do I have to write code to define what gets checked?**

No, the review is described in natural language. With the Kolena connector for Claude, you spell out three things in ordinary words: the fields you want, the checks to run, and the judgment calls your reviewers make. According to Kolena's listing in the Claude marketplace, Kolena then codifies that description into an Agent, which applies the same rules to every lease, invoice or filing that arrives afterwards. The listing presents this as a way to go beyond reading one file at a time, since the rules are set down once and reused on later documents.